**`axt-verify` exit status `1` from an inclusion proof mismatch**

`axt-verify` is Anthropic's open-source verifier for the Access Transparency transparency log (beta). It exits `1` when an event's inclusion proof does not reproduce the signed root hash. A release unable to rebuild a leaf version, the marker for which fields a log entry commits to, reports this for every event of that version. If all new events fail together and you lack the newest release, copy the state file, keep that copy and the output, and run the newest release on the original `--state` file. Already being on the newest release, or failures that survive the upgrade, means a security finding.